Server-side fallback moves the retry of a refused request into the API. When a model refuses, the API tries the request on another model and returns one response, and both attempts take place inside the same API call. This Claude Platform feature is in beta on the Claude API and on Claude Models on Google Cloud (Anthropic managed), under the beta header `server-side-fallback-2026-07-01`. A retry is not a promise of an answer, since the response can still end with the stop reason `refusal`.